Developers who need to build REST endpoints for FHIR resources such as Patient, Observation, Encounter, Condition or MedicationRequest, return correct status codes and error bodies, add SMART on FHIR authorization with OAuth scopes, or support Bundles, transactions, batch operations and paginated search have a dedicated guide in Anthropic's Claude for Healthcare plugin. That guide is the fhir-developer-skill, found in the anthropics/healthcare repository under `plugins/healthcare/skills/fhir-developer/SKILL.md`. Anthropic labels the whole plugin experimental: it is offered as-is for evaluation against test/sandbox systems, has no validation for clinical use, and is not a medical device.